**We replay recorded HTTP with `vcr`. Is that an upgrade concern?**

*Our tests for Claude API code use `vcr`, plus one fixture called `httpx_mock`. I assumed test tooling doesn't care about moving the `anthropic` Python SDK from 0.x to 1.x.*

It does care, and both tools need review. In 1.x the SDK's HTTP layer moved from `httpx` to its maintained fork `httpx2`, so mocking that patches `httpx` no longer sees SDK traffic. The failure is silent: nothing announces that the mock has been bypassed.

Search the test tree for all of these: `respx`, `pytest_httpx` and its `httpx_mock` fixture, `vcr`, and `MockTransport`. For each match, work out whether it is meant to intercept Anthropic SDK requests. Tests of that kind get edited as part of the upgrade, and each one has to stay meaningful.